**The `anthropic_beta_vaults` data source in the Anthropic Terraform provider**

The Anthropic Terraform provider, published on the Terraform Registry as `anthropics/anthropic`, manages an Anthropic organization and its Claude Managed Agents resources as code. It is in public beta, and Anthropic warns that breaking changes may require updates to a configuration. Among its data sources, which read existing objects rather than create them, `anthropic_beta_vaults` lists vaults and places them in a read-only attribute named `items`, a list with one object per vault.

No argument is required. The smallest valid block is empty:

```hcl
data "anthropic_beta_vaults" "all" {}
```

Three optional arguments adjust what that block does.

The Boolean `include_archived` decides whether archived vaults are part of the results. Because its default is `false`, the empty block above returns only vaults that have not been archived.

The Number `max_items` caps how many items are fetched. Leaving it unset fetches all items, and so does setting it to 0, which means that 0 removes the limit rather than asking for an empty list.

The third argument, `betas`, is a List of String that concerns the `anthropic-beta` request header. The data source always sends `managed-agents-2026-04-01` in that header, whether or not `betas` is set. Values listed in `betas` are added on top of that fixed value and on top of any `betas` configured on the provider itself; they do not replace either.